A home-renovation estimator uses a lead agent that farms out plumbing, wiring and roofing quotes to helpers. The developer pipes the session's event stream into an activity log and wonders why the helpers' individual searches and file reads are missing.

Nothing was dropped. In a Claude Managed Agents (beta) multiagent session, the coordinator and each subagent run in their own thread, a context-isolated event stream. The session-level stream is the primary thread. It shows the coordinator's trace plus a condensed view of subagent activity: thread status transitions, such as `session.thread_status_running`, and cross-thread messages, such as `agent.thread_message_received`. It doesn't show every subagent tool call.

For the plumbing helper's full activity, the log uses the per-thread endpoints. In the Python SDK, with that helper's thread id:

```python
events = client.beta.sessions.threads.events.list(thread_id, session_id=session_id)
```